Pausing at a business check prompt is the right move for a government agency using Claude through a vendor: it asks its account team or Anthropic support first and starts the check only afterward. Elsewhere on the vendor-link form in the Verification Portal, the agency offers a government web page naming it and may pass over registration details, majority owner and the finance figure. Registration details are still expected from separate legal entities and from government-owned or controlled labs, enterprises or funds. The category with these allowances is the public body.